Praveen Neppalli Naga, Uber's Chief Technology Officer, gave a warning about his company's engineering infrastructure on Office Hours with Boris Cherny, a claude.com series. In his words: “We spent the last 10 years building infrastructure based on human volume. It’s not going to scale for the volume of agent diffs that’s going to follow.” Agent diffs here means code changes produced by AI agents rather than by people.